**The `agent` field and `claude agents`**

The `agent` field in Claude Code's `settings.json` began to be honored for dispatched sessions in version 2.1.157. The change applied to `claude agents`, the agents view from which sessions are dispatched. Alongside it, the changelog listed a flag that overrides the value given in the settings file:

```
--agent <name>
```